**Tunnels API: status and required header**

The Tunnels API, part of the Claude API, is in research preview. Two conditions apply to using it. First, requests to it, such as `GET /v1/tunnels`, require this beta header:

```
anthropic-beta: mcp-tunnels-2026-06-22
```

Second, the Tunnels API may change without a deprecation period, so an integration can't count on a transition phase before its behavior or shape is altered.